# Worked example: reading the result of a Plugin upload

An administrator at a Claude Enterprise organization uploads a new version of the "Code Review Helper" Plugin with the Claude API's Create Plugin Version endpoint. (The Plugins API is not offered to Claude Platform (Claude Console) organizations or to organizations with HIPAA readiness enabled.) The call returns HTTP 200, and part of the PluginVersion object, the record of the stored version, reads:

```json
{
  "components": [
    {
      "description": "description",
      "name": "review-pr",
      "type": "skill"
    }
  ],
  "content_scan": {
    "assessment": "warn",
    "reason": "credential_exposure",
    "status": "completed"
  },
  "created_at": "2026-03-14T09:26:53.589793Z",
  "display_name": "Code Review Helper"
}
```

**What is in the version?** The `components` array answers this. Its single entry gives the name `review-pr`, the type `skill` and a description. A null in place of the array would mean only that the contents were not enumerated.

**What does the timestamp say?** `created_at` is in RFC 3339 format, and this value is 14 March 2026 at 09:26:53.589793 UTC.

**Was the scan clean?** It was not. Although the upload succeeded, the content scan came back with the assessment `warn` for the reason `credential_exposure`. A 200 status shows that the version was stored, and it can still be accompanied by a scan warning.

**Are members getting this version?** The response does not say. A new version becomes the one served to members unless the Plugin's served version has been pinned, so the administrator reads the Plugin back to see which version it serves.